Claude Opus 5 and Claude Haiku 5.5 can both go through a whole turn without thinking once, as long as the request's effort is `high` or lower. The reply then has text and tool calls and no other content. The Messages API value behind this behavior is `"disabled"` in `thinking.type`, and only models that accept it can be sent this Python SDK argument:

```python
thinking={"type": "disabled"}
```